**The Helm chart made my MCP tunnel for me. How do I find out its hostname?**

You're looking for the tunnel domain. After a programmatic-access install of Anthropic's MCP tunnel Helm chart 2.1.0 (MCP tunnels are in research preview on Claude Platform), read it from the `mcp-tunnel` Secret:

```bash
kubectl -n mcp-tunnel get secret mcp-tunnel \
  -o jsonpath='{.data.tunnel-domain}' | base64 -d
```

The Claude Console shows it too. Go to the MCP tunnels page at `platform.claude.com/workspaces/default/resources/mcp-tunnels`, use the workspace picker in the sidebar to select the workspace holding the tunnel, and open the tunnel's detail page. You need this domain to verify the deployment, since Claude reaches each server at `<route>.<your-tunnel-domain>`.